"Model IDs and versioning" is the Claude Platform page that explains how model IDs, aliases, and pinned snapshots work. It is published at https://platform.claude.com/docs/en/about-claude/models/model-ids-and-versions. A model ID is the string that identifies a Claude model on a platform, for example `claude-fable-5-1` for Claude Fable 5.1 on the Claude API. The page covers IDs like that one together with aliases and pinned snapshots.